**Q: In the Anthropic Go SDK I wrote `AutoStop: false` in the work poller options for our self-hosted Managed Agents dispatcher. Is that the right way to switch it off?**

Wrap the value: automatic stopping is disabled with `AutoStop: param.NewOpt(false)`. You want it off when the container you launch for a session makes the stop call itself. Build the poller with `environments.NewWorkPoller`, then consume it with three methods: `Next()` to advance, `Current()` to get the item, and `Err()` to check for failure.

```go
poller := environments.NewWorkPoller(ctx, client, environments.WorkPollerOptions{
	EnvironmentID:  environmentID,
	EnvironmentKey: environmentKey,
	AutoStop:       param.NewOpt(false),
})
for poller.Next() {
	item := poller.Current()
	launch(item) // your own code; skip non-session items
}
if err := poller.Err(); err != nil {
	return err
}
```

The options struct also has `BlockMs`, `ReclaimOlderThanMs` and `Drain`.